Linked billing on the Claude Platform (beta) uses one link for the whole customer organization when connecting to a third-party platform. A Console user with an Owner, Admin or Billing role approves that link, which means it works the same for an individual developer as for a large team. Customers approve each platform that they link.